A recipe-planning app was prototyped in Python, and its developer is porting it to Java. She worries that she must re-test how long chats are handled and rebuild streamed replies herself. The prototype uses the SDK helper for message threads, the beta Claude Messages API feature that keeps a conversation on the server briefly so that later requests send only new messages. That helper behaves the same in the C#, Go, Java, PHP and Ruby SDKs as in Python and TypeScript, so what she learned carries over. It also does more than send a turn: it offers streaming a turn, `append`, `update`, `fork`, `params`, a tool runner on the thread, and structured output. The port needs Java SDK 3.2.0 or later, just as the prototype needed Python `anthropic` 2.2.0 or later. The Rust SDK is the exception, with the `thread` parameter but no helper.